A podcaster might want to locate one moment somewhere in their episodes, turn it into a clip, edit it, clean up the sound, add captions and branding, write show notes and social posts, and then publish it to their channels. Each of those steps is something Claude can handle when connected to Riverside, according to that platform's listing in the Claude marketplace. Riverside is an end-to-end platform for creating videos and podcasts.